# Design note: following a long investigation with a Claude Code artifact

**Goal.** Track a deploy-failure investigation visually while Claude Code works. The output is an artifact, a web page on claude.ai that updates in place during the session.

**Starting the page.** Claude sometimes publishes an artifact on its own when the output suits a page, but an explicit request removes the guesswork. Naming the feature or describing the visual result in plain words is enough:

```text
Build a dashboard artifact of last week's deploy failures by service and keep it updated as you investigate.
```

If Claude answers that it can't publish, or produces only a local HTML file without a link, artifacts aren't enabled for the session, and the availability requirements need checking first. The message `Artifacts need a claude.ai login` calls for signing in.

**How the turn starts matters.**

- *Remote Control.* A prompt sent this way from claude.ai, Claude Desktop, or the Claude mobile app opens no tab on the machine running the session. A tab opens there when Claude next publishes the artifact from a prompt typed at the terminal.
- *Session-scoped scheduled task.* If the task's firing starts the turn, Claude Code asks before the first publish of each artifact. Plan mode triggers the same question. Both rules apply outside `bypassPermissions` mode, and auto mode substitutes the classifier's review.

**Back at the terminal.** `Ctrl+]` reopens the most recent artifact of the session. The `⧉` pill under the prompt gives the artifact's name, or the number of artifacts when there are several, and clicking it in fullscreen mode opens the `/artifacts` list.